**Q: I assumed PeekMessage sits and waits until something arrives in the queue. Is that wrong?**

Yes, it is. The Zoom plugin's Windows message loop guide for the Zoom Windows SDK describes `PeekMessage` as non-blocking: when the queue is empty, it returns immediately. That behavior gives it high flexibility, since your code regains control and can check a timeout or a flag. The cost is that a loop built on it can spin the CPU, so the guide says to add a sleep, as in this wait loop:

```cpp
while (!g_authenticated) {
    MSG msg;
    while (PeekMessage(&msg, NULL, 0, 0, PM_REMOVE)) {
        TranslateMessage(&msg);
        DispatchMessage(&msg);
    }
    std::this_thread::sleep_for(std::chrono::milliseconds(100));
}
```